Because Claude's latest reply becomes part of the next request, a chat loop estimates size as `response.usage.input_tokens + response.usage.output_tokens`. Once that sum exceeds a threshold chosen close to the actual input budget, and more turns are coming, the loop calls `client.beta.messages.create` in the Python SDK with unchanged model and system prompt, `betas=["compact-2026-09-04"]`, `messages=history` and `compaction={"type": "summarize"}`. A missing summary leaves the history intact until a retry after the next turn. A `"compaction"` stop reason triggers replacement, never appending. This is the loop pattern for on-demand compaction, a Claude API beta.

```python
if summary.stop_reason == "compaction":
    history = [{"role": "assistant", "content": summary.content}]
```